**When Claude can't make files or run code**

Creating files such as spreadsheets and running code are normally part of what Claude does in the experience that combines Claude Cowork and chat. One kind of chat currently allows neither, even though it remains usable: the incognito chat. A request for a slide deck file therefore can't be fulfilled there. The combined experience reaches Pro, Max, and Ultra accounts in stages, and Team and Enterprise plans with Chat and Cowork unified on.